A backend developer asks Claude in Slack to log Docker in to the company's Amazon ECR registry and install internal packages from AWS CodeArtifact. Neither step works, and he starts reviewing the role's permissions.

Permissions aren't the explanation. The channel uses an AWS role connection from Claude Tag's federated agent access, and Agent Proxy replaces the `Authorization` header of any request that the connection covers. Two limits follow on the hosts in the connection's **Allowed hosts** (current behavior, may change):

* **Amazon ECR**: Docker can't log in to a registry, because the registry password is replaced with an AWS signature.
* **AWS CodeArtifact**: package managers such as npm and pip can't use it, because their CodeArtifact token is replaced with an AWS signature.

He can see which hosts the connection covers in the **Allowed hosts** column of the **Cloud roles** table.